**My Cowork briefing flagged a metric that dropped. How do I find out why?**

Ask Claude to go deeper on that alert in a follow-up message. Cowork, the Claude workspace connected to your tools, pulls the related threads, tasks and history so you can understand what is driving the number. Naming the metric and the places to look makes the request clear. For example:

"Tell me more about the pipeline velocity drop. Pull the full thread from #sales, any related tasks, and what's been discussed about those slipping deals."

That gets you the full context behind the dashboard figure.